Tomasz is a retired engineer spending the winter abroad. One sealed envelope back home looks important and he wants to see inside it, while several catalogues can be destroyed and some old statements only need to be put away.

He has an account with LegalZoom Virtual Mail, which digitizes postal mail, and LZ Virtual Mail brings that service into Claude. Through it he can request that eligible items be opened and scanned, which answers the question of the envelope. He can also archive, organize or securely shred eligible mail, which covers the statements and the catalogues. The word "eligible" matters here, because some features depend on the actions available for each mail item. Tomasz should also allow for a wait, since physical mail requests such as opening an envelope may require processing time.